**Who should receive the enrollment link? My contact sees "Admin access needed"**

*I sent a Verification Portal link for a Claude API user profile to an engineer at my customer's company, and they got "Admin access needed." What went wrong?*

Your contact isn't an admin or owner of the Anthropic organization they picked, and only those roles can link a user profile to an organization. They can switch to an organization where they do hold one of those roles. Otherwise, tell the customer that an admin or owner of their Anthropic organization has to open the link.

Aim for that person from the start. Anyone holding an enrollment link can use it until it expires, so give it only to the end customer it was created for.